**Keeping each conversation's requests together on disk**

Breaks in preserved thinking, where a model such as Claude Mythos 5.1 loses earlier reasoning after a history edit, are found by comparing each Claude API request with the next one from the same conversation. Storage follows that need: separate conversations go in separate files, and within a file the request bodies appear one per line, in the order they were sent. These are JSON Lines files with the `.jsonl` extension, and the diff script `prefix_diff.py` takes one as its argument.